"Minimal Repro + Logs" is the sixth and last step of the Meeting SDK triage intake in the Zoom plugin for Claude. It collects minimal steps to reproduce the problem and the SDK logs, pointing to `general/references/sdk-logs-troubleshooting.md` for the latter. For web issues the step also collects the browser and OS, the console errors, and whether a corporate proxy or adblock is present.